`POST /v1/agents` is the Claude Managed Agents call that creates an agent, defined by its name, model and system prompt, according to the launch-your-agent skill's primitive map. Agents are versioned, so updating one yields a new version. Several other primitives travel inside the same create call: tools and their permission policies in `tools[]`, skills in `skills[]` (xlsx, docx, pptx, pdf or custom), and a coordinator plus roster in `multiagent`. The skill writes `multiagent` into `agent.json` only when it is earned.